Claude Mythos 5.2's `thinking` blocks hold its reasoning from earlier turns, and two rules protect them. First, pass them back unchanged on every turn, including the empty ones. Second, replay a stored conversation through the account that produced it or an account linked to that one. The API drops Claude Mythos 5.2 thinking blocks that another account produced.